**I'm new to the Claude C# SDK. My build tool takes several minutes, and I'd like to tell Claude "still working" and send the output afterwards. Which classes do I use?**

That pattern is called async tools on the Messages API. Your first `tool_result` says that the call is running, and a later one carries the outcome. Three C# pieces are involved:

```csharp
AnthropicClient client = new() { MaxRetries = 10 };
```

This client retries 10 times. Next, put `new WaitTool20261101 { MaxWaitSeconds = 600 }` into the `List<ToolUnion>` that holds your tools. Claude calls this wait tool when it has nothing left to do until a result arrives, and your application answers the call. Finally, set `Status = ToolResultBlockParamStatus.Running` on the `ToolResultBlockParam` that answers the build call first.